**How can I tell whether I botched the value of my subagent concurrency variable in Claude Code?**

Run the diagnostic command from your shell:

```
claude doctor
```

Claude Code 2.1.359 (January 5, 2027) improved `claude doctor` to name an invalid value in either of two environment variables: `CLAUDE_CODE_MAX_CONCURRENT_SUBAGENTS` and `CLAUDE_CODE_WORKFLOW_MAX_CONCURRENT_AGENTS`. If you set one of them to something Claude Code doesn't accept, the output names it, and you can correct the setting. This check arrived with 2.1.359, so use `claude --version` to confirm your release before taking a clean report as a sign that the values are valid.